Whether a streaming request names `claude-opus-5-6`, `claude-sonnet-5` or `claude-haiku-5-5`, it can receive tool input fragments before the parameter is complete. Availability covers every model, which leaves a developer free to choose one on other grounds. What activates the behavior is `eager_input_streaming: true` on a user-defined tool together with streaming enabled on the request. Anthropic calls this fine-grained tool streaming, and the JSON it delivers may be incomplete or invalid.